# Questions and Answers on Claude's Social Studies Differentiation Skill

These answers describe the social studies instructions in `k12-lesson-differentiation`, an Anthropic skill that turns one lesson into Below, At and Above tiers.

**Must the teacher supply a lesson?**
The skill recognizes four situations. In Scenario A the lesson is already in the conversation and is used directly, with no request to resend it. Scenario B covers an uploaded file and Scenario B2 a URL. In Scenario C nothing is present, so Claude is told to ask before proceeding for pasted text, a file, or the grade + topic + standard, and for the state as well if that is unknown.

**Can the C3 Framework serve as the standard?**
No. The skill classifies C3 as an inquiry design framework and not a standards document. It draws on C3 for the inquiry arc, sourcing, argumentation and civic action, and defers to state standards on what students must know and be able to do. A teacher who references C3 directly gets tasks structured by its inquiry arc, with content scope still anchored to the state standard.

**Do Below students get different material to think about?**
Rule R2 says all tiers engage the same essential question and source context, and only the supports vary. Reserving rich primary sources or compelling questions for At and Above students while handing worksheet drills to Below students is ruled out.

**Why not assume older students can already source a document?**
Sourcing asks "who produced this, why, and under what conditions?" The skill calls it the foundational disciplinary skill and the prerequisite for contextualization and corroboration. It holds that disciplinary thinking skills do not follow a strict grade-level progression, so sourcing is handled as a taught routine and not an assumed capacity.